Someone going back over last month's budget, examining a single category of spending, or putting money aside for a next milestone is doing one of the tasks suggested for an integration that links Claude to financial accounts. These three suggestions come from the Claude marketplace page for OnePay, the integration that connects Claude to a user's OnePay accounts.